**Before and after: behavior that changed in Claude Code 2.1.269**

Some entries in a Claude Code release add features, and others alter how an existing feature behaves. The items below from version 2.1.269 are mostly of the second kind.

**Posting review findings.** Before the release, `/ultrareview --post` launched a second cloud session to put its comment on the pull request. Afterward, the comment is posted directly once the findings arrive, and the command prints the comment link.

**Artifact database reads.** Reads from an artifact database that save into the session scratchpad used to stop for working-folder approval. They no longer stop for it. The change is specific to reads that save into the scratchpad.

**The "Unknown skill" error.** The Skill tool still returns this error, but it now names the plugin skill's full name when the bare name matches exactly one plugin skill.

**Keyboard shortcuts.** Support improved over SSH and in unrecognized terminals. A terminal that answers the kitty keyboard query now gets Shift+Enter and Ctrl+Shift shortcuts. Two named examples are foot and Alacritty 0.16+.

**Claude Tag routines in Slack.** Each run of a scheduled routine in a Slack channel formerly produced a new top-level channel message. A run is now able to reply in a thread that already exists.

**Claude Tag GitHub administration.** In admin settings, the Connect all and Disconnect actions on a GitHub installation are now preceded by a confirmation dialog, added as protection against accidental organization-wide changes.